`ContentBlockParam` is the wrapper type that lets different kinds of content share one user message in the Claude Java SDK. A document goes in through `ContentBlockParam.ofDocument(...)`, which takes a `DocumentBlockParam`. Text goes in through `ContentBlockParam.ofText(...)`, which takes a `TextBlockParam`. The wrapped items are collected in a list and added to the request builder with `.addUserMessageOfContentBlockParams(...)`:

```java
.addUserMessageOfContentBlockParams(List.of(
    ContentBlockParam.ofDocument(doc),
    ContentBlockParam.ofText(TextBlockParam.builder().text("Summarize this").build())))
```

In this fragment `doc` is a `DocumentBlockParam` built earlier. All three classes come from `com.anthropic.models.messages`.